Dana manages a fleet of agency laptops through Intune, and every one of them runs Claude Desktop connected to Claude for Government. The communications office has asked for a new banner message in the app, so she opens a change ticket and starts planning a redeployment of the configuration profile, which is the managed setting bundle that gives each device the address of Claude for Government.

She can close the ticket. The banner message is controlled on the tenant and organization configuration pages in the Claude for Government portal, along with available products and features, connectors and usage limits. Changes made in the portal do not need to be pushed to devices, because Claude Desktop re-checks Claude for Government for changes on its own. An administrator edits the banner in the portal, and each installed app picks it up at a later check. Dana leaves Intune alone.